The `triage-nda` skill, part of the Legal plugin in Anthropic's knowledge-work-plugins repository, holds that a non-disclosure agreement must include an independent development carveout. This is an exclusion for information independently developed without reference to or use of the disclosing party's confidential information. If the carveout is missing, the skill's redline adds the standard one. The skill warns that its absence could create claims that internally developed products or features were derived from the counterparty's confidential information.